**Which setting bounds fetched content in an agent's context?**

Page content that an agent retrieves with `web_fetch` is included in its context, and Claude Managed Agents (beta header `managed-agents-2026-04-01`) lets a developer put a ceiling on that amount. The ceiling has to be a whole number greater than zero. It is written on the `web_fetch` entry in the agent toolset's `configs`, and it does not apply to `web_search`. The field is named `max_content_tokens`, as in this Python entry:

```python
{"name": "web_fetch", "max_content_tokens": 50_000}
```